No real customer questions exist yet for a garden center's plant-care assistant, which opens next month. The developer has placed care guides in Claude's prompt as knowledge base entries and wants an early look at whether Claude uses them as intended.

One quick check is to have Claude quiz itself. Anthropic's IT support example ends its knowledge base prompt with this request:

```text
Write some test questions for yourself and answer them using the knowledge base, just to make sure you understand how to use the knowledge base properly.
```

In that example's reply, two made-up users ask about a forgotten password and about working from home, and each answer follows the matching entry in the required format. The garden center developer can append the same sentence after the care guides and response format, then compare the trial answers with the guides.